A member of a Claude organization can't export their data from a phone app, because neither Claude for iOS nor Claude for Android offers exports. They need Claude Desktop or Claude on the web, where the export lives under Settings > Privacy. It works there after an Owner or Primary Owner has enabled "Allow members to export their own data."